A restaurant owner has fallen behind on answering customer comments on Google and wants help catching up, but she does not want anything posted in her name before she has read it. The Windsor.ai for Organic Traffic plugin for Claude includes a slash command that works in that order:

```
/review-replies
```

It does three things. First, it finds Google Business Profile reviews that have no owner reply. Next, it drafts replies. Finally, it publishes them, and this step comes only after the user approves. The Claude marketplace listing words it as "draft replies, and publish them after you approve." The owner therefore reads the drafts, and a reply goes public once she has given her approval.